**Worked example: five business units, one Claude Enterprise organization**

Pluto, an example company, has five business units and is deciding how many Claude Enterprise organizations to run. An organization is the boundary around members, groups, settings, and data, and every Anthropic contract creates at least one.

*Contracts.* Pluto has one contract with Anthropic, so nothing calls for a split along contract lines. That split applies when business units need separate contracts, and separate cost centers on one bill don't qualify. Had the units needed their own contracts, Pluto would run one organization per contract and repeat all five rollout decisions for each, as separate rollouts.

*Identity.* The company has one identity provider.

*Data isolation.* No unit has to be kept from the others' data, including the regulated unit, Payments & Trust.

Pluto therefore runs one organization. Payments & Trust does need tighter controls than the other four units, and Pluto supplies them with groups and permissions inside the single organization. The same reasoning covers separate spend caps, different connector settings, or a stricter posture for any one unit: these are group-and-role work and give no reason to split.

This design puts weight on group membership, since a control is only as accurate as the membership list underneath it. Directory sync (SCIM) addresses that by automating provisioning and the group structure. When someone changes teams in the company directory, Claude follows. Provided the directory is already accurate, sync keeps the Claude groups matched to it with no manual upkeep.